**Auto-connect and Auto-connect with your identity provider**

**Auto-connect** and **Auto-connect with your identity provider** are two switches among the OAuth fields of a Claude Desktop managed MCP server set to **Bring your own client**. They give users a connection to the server without a click, in Claude Desktop 20.10192.0 or later. Both are off until an administrator turns one on and fills in the fields that it requires. Either switch requires **Scope**, and **Auto-connect with your identity provider** requires **Authorization server**.